**Membership management on Claude Team and Enterprise plans**

Membership management permissions on Claude Team and Enterprise plans come in two tiers. Admins, Owners and the Primary Owner can invite new members, remove members and cancel invitations. Inviting or removing Admins and Owners is restricted to Owners and the Primary Owner, and so is modifying roles. Users have no membership management permissions.